A machine learning engineer doubts that an AI coding tool can cope with a very large body of existing code, and she wants a real test with numbers attached. Anthropic reported one in its January 21, 2026 article "Eight trends defining how software gets built in 2026." Engineers at Rakuten tested Claude Code on a complex technical task: implementing an activation vector extraction method in vLLM, a codebase of 12.5 million lines. According to Anthropic, Claude Code finished the job in seven hours of autonomous work and achieved 99.9% numerical accuracy. The account gives her the size of the codebase, the time taken and an accuracy figure. It describes a single task at one company, which Anthropic presented as an example of organizations putting agentic coding into practice.